**Token exchange gives 401 "Authentication failed" and nothing else. Where's the actual reason?**

It's in the Claude Console. A failed Workload Identity Federation exchange for the Claude API can come back as an opaque `401` `authentication_error` whose message is only `Authentication failed`. To learn why the exchange was denied, open the authentication history page at `platform.claude.com/keys/workload-identity?tab=history`, which shows the deny reason.

If your workload presents a JWT-SVID (a SPIFFE identity token) issued by SPIRE, also compare SPIRE Server's `jwt_issuer` with the URL you registered as the federation issuer. A mismatch between those two is the leading SPIRE-side cause of failure.